**Cache hit rate for our Claude traffic: which fields?**

Two fields in the rows of `GET /v1/organizations/analytics/usage`, part of the Usage and Cost Analytics API. Compare `cache_read_input_tokens` with `uncached_input_tokens`, and you have the organization's real prompt cache hit rate.

Cache creation is not mixed into either number. Each row reports it in its own fields, next to output:

```
uncached_input_tokens
cache_read_input_tokens
cache_creation.ephemeral_5m_input_tokens
cache_creation.ephemeral_1h_input_tokens
output_tokens
```

An unfiltered read covers the whole organization, so the rate describes all of its traffic rather than one application.